# Decision guide: which error should an MCP 2026-07-28 server return?

A server built on the Model Context Protocol (MCP) specification version 2026-07-28 reports most failures as JSON-RPC errors with a numeric code. These questions separate three of those codes and one case that is reported differently.

**Is the problem in the HTTP headers?** When header values disagree with the corresponding values in the request body, or required headers are missing or malformed, return `HeaderMismatchError` with code `-32020` (`HEADER_MISMATCH`). The HTTP status MUST be `400 Bad Request`.

**Did the request parameters fail validation?** Return `InvalidParamsError`, code `-32602`, which says that the method parameters are invalid or malformed. It covers these cases:

| Area | Situations that produce `-32602` |
|---|---|
| Tools | Unknown tool name; request that does not satisfy the `CallToolRequest` schema |
| Prompts | Unknown prompt name; missing required arguments |
| Pagination | Invalid or expired cursor value |
| Logging (deprecated) | Invalid log level |
| Sampling (deprecated) | Missing tool result; tool results mixed with other content |

**Are only the tool's arguments invalid?** This is the exception. Invalid tool arguments are reported as a tool execution error with `isError` set to true, and `-32602` is not used for them. Prompts differ on this point, since missing required arguments for a prompt do produce `-32602`.

**Did something unexpected happen on the receiving side?** Return `InternalError`, code `-32603`. It is meant for an unexpected condition that prevents the receiver from fulfilling the request:

```json
{ "code": -32603, "message": "Internal error" }
```

Logging and sampling are deprecated features, so their rows matter to implementations that still support them.